Guessing square footage 30% too low is enough to make a profitable job lose money, and the business owner has no way to renegotiate afterward. A photo with nothing in frame for scale shows make, model, condition and access, but it cannot give dimensions. A line like "Approximately 4,200 sq ft based on the photos" is therefore the thing to avoid. The safer route is to ask the owner for the figure, or to price by unit with an adjustment line tied to field verification. This guidance for Claude comes from the proposal-builder skill's gotchas file in Anthropic's Small Business plugin.